From a shell, dropping one workspace from a telemetry destination's list on the Claude API takes a single curl request. Set `DESTINATION_ID`, `WORKSPACE_ID` and `ANTHROPIC_API_KEY`, then run:

```bash
curl https://api.anthropic.com/v1/organizations/telemetry_destinations/$DESTINATION_ID/workspaces/$WORKSPACE_ID \
    -X DELETE \
    -H 'anthropic-version: 2026-10-21' \
    -H "Authorization: Bearer $ANTHROPIC_API_KEY"
```

The key travels in the `Authorization` header, and both IDs sit in the URL. The request invokes the beta endpoint named Remove a Telemetry Destination Workspace.